**Q: We give different teams different Claude Code settings, and a colleague reshuffled which team gets what last week. I'm curious what that looks like in the Compliance API activity feed. Is there an event for it?**

There is: `org_claude_code_managed_settings_assignments_updated`. The Claude Compliance API records this activity when the organization's group-based managed-settings assignment list for Claude Code is replaced.

The assignment list has two parts. The first is a ranked mapping of user groups to settings profiles. The second is an optional catch-all profile, which applies to users who belong to none of the listed groups. The activity describes a replacement of that list, and it includes an `actor`. To retrieve these records, call:

```
GET /v1/compliance/activities?activity_types[]=org_claude_code_managed_settings_assignments_updated
```